**Q:** A remote participant starts sharing in my Zoom Video SDK app on Windows. Which statuses should trigger a subscription, and can I render the share myself instead of letting the SDK draw it?

**A:** Subscribe when the status is `ZoomVideoSDKShareStatus_Start` or `ZoomVideoSDKShareStatus_Resume`. The Zoom plugin in Anthropic's knowledge-work-plugins repository shows two options, both reached from the `pShareAction` passed to `onUserShareStatusChanged`. With the Canvas API the SDK renders into your window. With the Raw Data Pipe your delegate receives the frames and you render them yourself.

```cpp
// Canvas API (SDK-rendered)
IZoomVideoSDKCanvas* shareCanvas = pShareAction->getShareCanvas();
if (shareCanvas) {
    shareCanvas->subscribeWithView(shareHwnd, ZoomVideoSDKVideoAspect_Original);
}

// OR Raw Data Pipe (self-rendered)
// IZoomVideoSDKRawDataPipe* sharePipe = pShareAction->getSharePipe();
// sharePipe->subscribe(ZoomVideoSDKResolution_720P, myDelegate);
```